**It looks to me like the agent in an openshell-policy sandbox could read its own session token. Is that true, and what stops it touching other sessions?**

It is true. In the openshell-policy design in anthropics/claude-quickstarts, the agent's shell runs as the worker's user, so it can read its own Claude Managed Agents session token. As a child of the worker, the shell can also use the six routes of the base policy rule. Four of those routes are pinned to the agent's own session, which keeps them from reaching any other. The two work item routes, `work/*/heartbeat` and `work/*/stop`, are pinned only to the environment. On those two, the limit is the API's check of the session token rather than the policy.